**Claude Opus 4.1 retirement warnings in Claude Code**

Claude Opus 4.1 became the subject of retirement warnings in Claude Code 2.1.353, released December 18, 2026. Two dates were given. On Bedrock, the model's retirement was set for January 8, 2027. On Vertex, it had already been retired on September 14, 2026. The way to move to a different model is the `/model` command.